**Two legal artifacts in Claude for legal teams**

Anthropic's Claude for legal teams page (claude.com/solutions/legal) positions Claude as handling the first pass on contracts, regulatory change, and renewals, so that a legal team can spend its time on the decisions that need a lawyer. Part of that first pass is delivered through legal artifacts, which Anthropic defines as ready-made templates that a team can edit to make its own. Two of them show how the work is divided between Claude and the lawyers.

The first artifact checks contracts against a playbook, the document in which a team records its positions on contract terms. The user attaches the playbook and the contracts to check. Claude marks each clause with one of four labels: standard, fallback, deviation, or missing. The quoted wording of the clause appears beside the team's position, and anything that needs sign-off goes to the right approver.

The second artifact shows each open matter and its next step. Its inputs are a matter list and recent activity. From these, Claude sorts each matter by stage and names what comes next for it. It also flags three time-sensitive items: hearings, limitation dates, and offers about to run out.

In both artifacts, as Anthropic describes them, the team supplies its own material and Claude sorts, labels, and flags it. The playbook artifact works clause by clause, while the matter artifact works matter by matter. The same page states that a lawyer stays in charge of the work and judgment.